**What the PagerDuty connector for Claude does**

The PagerDuty connector for Claude works with a user's PagerDuty account. Its Claude marketplace listing names four activities that it supports: managing incidents, creating services, scheduling overrides and tracking on-call rotations. In the listing's own words, users can "Manage incidents, create services, schedule overrides, and track on-call rotations with your PagerDuty account".